**Is there something in the Claude marketplace for working with Our World in Data charts and numbers?**

Yes. The Claude marketplace lists a plugin called Our World in Data, at claude.com/marketplace/plugins/our-world-in-data. It supplies agent skills for working with Our World in Data, and its listing describes four kinds of work. The first is searching the charts, explorers and articles that Our World in Data has published. The second is fetching the data and metadata that sit behind those items. The last two are embedding charts and citing the original sources. The listing page carries an "Add to Claude" link for the plugin.